**Our backup predates 0.20.0. Can we go straight past the schedules step?**

*A colleague's restore checklist for self-hosted Claude Managed Agents includes pausing scheduled deployments and ending workflow runs. Our dump was taken on an older release, so I'm unsure it's relevant.*

You can skip it. What decides this is the release that the backup was taken on. A backup from 0.20.0 or later can contain work that restarts the moment a server starts: scheduled deployments run on the backup's schedules, and dynamic workflow runs that were open at backup time resume. For those backups, you pause the scheduled deployments and end unwanted runs before starting any server. A backup from any earlier release leaves out the whole step of stopping schedules and workflows, so you go from revoking outdated credentials to starting the old server.